Claude Tag accepts corrections from anyone in the thread while it works on a bug fix. A participant replies in the thread to ask for a change or a different approach, and there is no need to tag Claude again. Claude then updates the same pull request. For example, the engineer who owns the affected code can reply to redirect the fix, even though someone else made the first request.